Look at how often your current Claude model succeeds to predict where an upgrade's saving will come from. If it mostly fails, more passes drive the saving. Tasks solved rose from 15% to 41% and cost per solved task dropped 56%, from $63 USD to $28 USD, when Claude Opus 5 replaced Claude Opus 4.8 at `high` effort on Terminal-Bench 3. If it mostly succeeds, cheaper attempts drive the saving. Scores stayed about level, 91.9% to 92.8%, while cost per solved task fell 78% when Claude Opus 5.5 (default `medium`) replaced Claude Opus 5 (default `high`) on Anthropic's SWE-bench Pro subset.